**Q: Our internal deploy tool isn't in the connector list for Claude Tag. Does that mean Claude can't use it from Slack?**

It can, as long as the tool has an API. The **Add a connector** list in Claude Tag shows common services only, and any app with an API can be connected. A connector gives Claude its own credential for a tool so it can act there from Slack channels.

Open the **Add a connector** dialog, go to the bottom of the list, and select **Custom connector**. Then choose the **Credential type** that matches how your deploy tool authenticates, for example **Bearer** for an API key. You need permission to manage Claude's setup; in organization settings that means the **Owner** role or the **Claude Tag Admin** permission.